**Giving Claude skills from your own server**

A developer who runs an MCP (Model Context Protocol) server can have that server hand skills to Claude, each one a folder containing a `SKILL.md` file. The protocol piece that carries them is the MCP Skills extension, identified by the string `io.modelcontextprotocol/skills`. Anthropic's name for serving skills to Claude this way is Skills over MCP.